**An `APIError` with status 200?**

*Bit confused here. My Python listener on a Claude Managed Agents session caught an `APIError` whose `status_code` is 200. How can success be an error, and do I abort?*

That is an error event delivered inside the stream, which carries status 200. Reconnect. Anthropic's Python reference loop raises only on 4xx statuses other than 408, 409 and 429. For everything else, including 200, 5xx and errors without a status code, it sleeps 1 second and opens the stream again:

```python
while True:
    try:
        async with await sessions.events.stream(session.id) as stream:
            ...
    except APIError as error:
        status = getattr(error, "status_code", None) or 500
        if 400 <= status < 500 and status not in (408, 409, 429):
            raise
    await asyncio.sleep(1)
```

`sessions` is `AsyncAnthropic(max_retries=10).beta.sessions`.